**Q: A coworker mentioned a "batch tool" for Claude tool use. I'm new to this. What is it, and does it run the tools for me?**

It's a tool you define yourself, and your code still does the running. In the Claude Cookbook recipe published March 5, 2025, a batch tool is a meta-tool whose only job is to wrap several invocations of your other tools. Suppose you give Claude `get_weather` and `get_time` through the Claude API. Claude can make one call to `batch_tool` that lists both invocations, and your application unpacks that list and executes the calls together.

The purpose is to make batching explicit. It is designed to discourage the sequential back-and-forth in which Claude calls one tool, waits for the result, then calls another, paying an extra round trip each time. The pattern is optional.